How you reply to a message from Anthropic in Enterprise Frontier Safeguards (beta) depends on what it asks. When Anthropic poses a question, marked as below, the answer goes through your Anthropic account team.

```json
"kind": { "type": "question" }
```

When Anthropic requests a response on a Safety Case (`response_requested`), the answer is the response file containing your investigation's outcome. The third possibility is a warning, marked `warning`. These messages are Safety Notices, and `kind.type` is the field that tells the three apart.